Timeouts, automatic retries and 503 responses leave the outcome of an IP allowlist write uncertain in the Claude Admin API (beta), because an earlier attempt might have been saved. A 503 means that the list couldn't be read or saved, or that the save couldn't be confirmed. Wait a few seconds and read the list before trying again, here with the Python SDK:

```python
import anthropic

client = anthropic.Anthropic()

allowlist = client.beta.organization.ip_allowlist.retrieve()
print(f"ranges: {', '.join(allowlist.ip_ranges)}")
```

A refused request, by contrast, saves nothing. Repeating a write that was saved changes nothing if nothing else changed the list.